Regression analysis, hypothesis testing and predictive modeling fall under statistical analysis, while projections, portfolio analysis and financial metrics fall under financial modeling. Running simulations and processing experimental data count as scientific computing. Automated reports, sales analysis and dashboards make up business intelligence, and extracting and transforming data across formats is document processing. Anthropic named these five categories on May 22, 2025 as the key use cases for the code execution tool, the sandboxed Python feature of the Anthropic API.